A marketing coordinator wants to speed up sales of a backpack and asks the shop's assistant to add "almost sold out" to its page. The product's record shows plenty of stock. The catalog-listings skill, used by the merchant agent in Anthropic's anthropics/commerce-agents repository, tells Claude not to stage that edit. Staging is how the agent proposes a change for approval.

The rule covers any buyer-facing statement that the record contradicts. The skill's examples are a scarcity tag on a listing with ample stock and a discount that is not running, and the rule holds even when the operator asks for the statement by name. Claude is instead to give the figure that contradicts the request, here the stock count, and to offer wording that the record does support.